**Writing `spawn.sh` for Managed Agents in three passes**

A spawn script is the middle step of three in the sandbox-per-session setup for self-hosted Claude Managed Agents (beta). Before it comes an image with `ant beta:worker run` as the entrypoint. After it comes the poller, which claims work items on the host and calls the script once for each.

**Pass 1: read the secret.** A claimed work item can carry a `secret` that Anthropic issues for the session. The poller delivers the item as JSON on standard input and doesn't set a variable for the secret, so the script extracts it. Install `jq` on the poller host first.

```bash
#!/bin/bash
ANTHROPIC_WORK_SECRET="$(jq -r '.secret // empty')"
export ANTHROPIC_WORK_SECRET
```

**Pass 2: make room for output.** Choose a host directory, here `/host/outputs`, and give each session a subdirectory.

```bash
mkdir -p "/host/outputs/$ANTHROPIC_SESSION_ID"
```

**Pass 3: launch.**

```bash
exec docker run --rm \
  -e ANTHROPIC_SESSION_ID -e ANTHROPIC_WORK_ID \
  -e ANTHROPIC_ENVIRONMENT_ID -e ANTHROPIC_BASE_URL \
  -e ANTHROPIC_WORK_SECRET \
  -v "/host/outputs/$ANTHROPIC_SESSION_ID":/workspace \
  your-image
```

Five variables go in, and `ANTHROPIC_ENVIRONMENT_KEY` is absent on purpose. The key is present in the script's environment but stays on the host, while the worker in the sandbox authenticates with the secret. A different launcher should receive the same five and nothing more from that environment.

The `-v` mount is how you retrieve deliverables once the sandbox has exited. Expect the downloaded `skills/` tree and intermediate files beside them.

To put the script in service, start the poller:

```bash
ant beta:worker poll --on-work ./spawn.sh
```